Lifeguard trainees drill themselves with a Ruby quiz app that sends the same pool-safety handbook to Claude Opus 5.6 (`claude-opus-5-6`) with every question. The developer wants the API to reuse that repeated text and is unsure what shape the instructions must take.

Prompt caching on the Claude API fits. In the Anthropic Ruby SDK, the system prompt goes in `system_:` as an array of text blocks. A cached block is a hash with `type`, `text` and `cache_control` keys, and the `cache_control` marker goes on the last block of the array:

```ruby
message = client.messages.create(
  model: :"claude-opus-5-6",
  max_tokens: 16000,
  system_: [
    { type: "text", text: examiner_instructions },
    { type: "text", text: handbook, cache_control: { type: "ephemeral" } }
  ],
  messages: [{ role: "user", content: "Quiz me on spinal rescues" }]
)
```

Afterwards, `message.usage.cache_creation_input_tokens` and `message.usage.cache_read_input_tokens` show whether hits occur.